Knitters ask a yarn shop's pattern assistant about substitutions, and the owner wants its answers drawn from two suppliers' sites. The developer is unsure whether that choice belongs with the container's network settings or with the browsing tools.

In Claude Managed Agents it belongs in both. The first place is `allowed_hosts` in the environment, the reusable container template. Under `limited` networking, that list determines which hosts `web_search` and `web_fetch` can return content from:

```json
{
  "networking": {
    "type": "limited",
    "allowed_hosts": ["wool.example.com", "cotton.example.com"]
  }
}
```

These entries also open the two hosts to the sandbox. The second place is the tool's `allowed_domains`, where the same sites are listed. Alternatively, `blocked_domains` can be set to shut some sites out. Both domain lists go on the tool's `configs` entry in the agent toolset, alongside `enabled`, which should be `false` for jobs that do not need the web.